Claude Managed Agents and the Claude Messages API both have async tools, which let Claude keep working while a slow tool runs and receive the result later. The difference lies in the tool loop. On the Messages API, where the feature is stable on select models such as Claude Opus 5, your application runs that loop, including doing the work, tracking running calls and waiting. In Claude Managed Agents, Anthropic runs the tool loop for you.